**A teammate says "Managed Agents webhooks" are how outside services start sessions. I thought they were status notifications. Who's right?**

You are. Managed Agents webhooks travel from Anthropic to you: they notify your HTTPS endpoint about session and vault state, with events such as `session.status_idled` or `vault_credential.refresh_failed`.

What your teammate describes is a different direction, from a third party to you. An example is a GitHub push handler on your server that receives GitHub's request and calls `sessions.create()` to start a session. That pattern is ordinary application code on your side, and it has no Anthropic-specific wire format. An app can contain both kinds: one handler that triggers sessions from outside events, and another that receives Anthropic's notifications about those sessions.